**`AnthropicSelfHostedEnvironmentAccess`**

`AnthropicSelfHostedEnvironmentAccess` is the managed policy to attach to the IAM principal that a self-hosted worker runs as, for Claude Managed Agents (beta) on Claude Platform on AWS. The worker is your process that runs the agent's tool calls. Attaching this policy is not the whole setup. The principal also needs two AWS Security Token Service (AWS STS) actions, `sts:GetWebIdentityToken` and `sts:TagGetWebIdentityToken`, which you grant in a policy you write yourself.